**What does the end customer see after logging in to the Verification Portal?**

*Curious what happens on Anthropic's side once my customer opens the enrollment link for their Claude API user profile and signs in. What do they click?*

The portal presents a card titled **Link your partner profile**. It names your platform, the user profile's ID, the end customer's organization, and when the invitation expires. Two choices are offered: **Link profile** accepts, and **Skip for now** continues into the portal without linking. Only an admin or owner of the organization can link.

Once they accept, the portal confirms with **Profile linked**. The customer stays in the portal afterward, where they can view the programs available to their organization, the Anthropic offerings that give approved organizations more access, and apply for them.